**`1m` buckets: at most 24 hours per request**

`1m` is the per-minute value of `time_bucket_width` in the beta Usage and Cost Analytics API. A request that uses it may cover 24 hours at most. Like any request that sets `time_bucket_width`, it must also include `ending_at`. Claude Enterprise organizations coming from the legacy `usage_report` and `cost_report` face tighter rules on both points: those endpoints allowed `1m` buckets to stretch over as many as 31 days, and they accepted `bucket_width` with no `ending_at`.